Two colleagues want different things. A privacy counsel wants to review everything approved since last week, while a product counsel has one idea for onboarding emails and wants to know what it means for the policy.

The policy-monitor skill in the privacy-legal plugin of Anthropic's claude-for-legal repository serves both and chooses its mode from how it is invoked. Sweep mode runs with no argument, with `--sweep`, or when triggered by schedule; it scans the outputs folder and compares all outputs since the last sweep against the current policy. Direct query mode runs when the user describes a proposed new practice; it compares that practice against the current policy and suggests updates.

```
/privacy-legal:policy-monitor
/privacy-legal:policy-monitor "We want to start using behavioral data to personalize onboarding emails"
```

The first command starts a sweep, and the second starts a direct query.